An empty or short page does not mean the end of results when listing projects or project attachments through the Claude Enterprise Compliance API. Entries can number below `limit`, even zero, with more still to come. Stop only when `has_more` is `false`. The final page of an attachment list carries these fields alongside `data`:

```json
{
  "has_more": false,
  "next_page": null
}
```

The `first_id`/`last_id` cursors that serve chats and the Activity Feed don't apply to these two lists. To advance, set the `page` query parameter to the opaque token returned in `next_page`.